Before paying for a lab testing membership, a freelance wedding photographer wants to check that it covers the two things she cares about most, her thyroid and her nutrient levels. She finds the Function Health listing on the Claude marketplace, which names the areas that Function's lab tests reach. Both of hers are there. The listing's sentence reads: "Test your heart, hormones, thyroid, liver, kidneys, toxins, nutrients, inflammation, autoimmunity, immunity and more." That is ten named areas, with "and more" signaling that the list is not complete. This is Function's own description of its testing. If she joins, the listing says members can securely view their lab test results, and the listing can be added to Claude from claude.com/marketplace/plugins/function.